`$defaults` is the entry that keeps the built-in Auto mode rules when an administrator writes the `autoModeRules` key for Claude Desktop on 3P (third-party mode, since version 6.28899.2). Each of the object's lists, which are `allow`, `soft_deny`, `hard_deny` and `environment`, should start with it. A list written without `$defaults` can replace the built-in rules.

```json
{
  "soft_deny": ["$defaults"],
  "hard_deny": ["$defaults"]
}
```

The organization's own rule lines come after that first entry in each array.